Two data-handling limits come with Claude Managed Agents, which is in beta: no HIPAA eligibility, and no eligibility for zero data retention (ZDR) unless the deployment is self-hosted Managed Agents under Legacy ZDR. A developer checking which API paths these limits cover will find three applicable endpoints. Agents are at `/v1/agents`, sessions at `/v1/sessions`, and environments at `/v1/environments`.